**Trailing slash and `{session_id}` in a Bedrock agent's S3 skill folder**

Seeing the literal text `{session_id}` in an agent object from Claude Managed Agents on Amazon Bedrock (beta) is expected. The service substitutes each session's own ID when that session is created, and the agent keeps the template variable unexpanded. The folder address also comes back ending in a single `/`, as in `s3://my-bucket/skills/{session_id}/`. Both behaviors belong to the `s3_uri` field of a skill whose type is `s3_mount`.